Three ski resorts have licensed the same snow-report writer, and each already buys its cloud services from a different vendor: one from Amazon, one from Google, one from Microsoft. The tool was tuned on Claude Opus 4.6, and its developer wonders whether she needs a separate model for each customer.

She does not, since Claude Opus 4.6 is offered on six platforms:

- Claude API
- Amazon Bedrock (bedrock-runtime)
- Claude Platform on AWS
- Claude Models on Google Cloud (Google managed)
- Claude Models on Google Cloud (Anthropic managed)
- Microsoft Foundry

The Amazon customer has two routes, the Google customer has two, and the Microsoft customer has Foundry. Five of the six platforms identify the model as `claude-opus-4-6`; Amazon Bedrock alone uses `global.anthropic.claude-opus-4-6-v1`. Claude Opus 4.6 is a legacy model, still available, with Claude Opus 5.6 as the current Opus.